A contract medical writer has four trials on his desk and needs to know which document to request for each product description. Section 6.1.1, Study Intervention Description, of the FDA Clinical Protocol Template in Anthropic's anthropics/healthcare clinical-trial-protocol skill asks him to describe both the study intervention(s) and the control product, and it lists where that information can usually be found. The right document depends on the product's type and status:

- Investigational drug or biologic: the IB.
- Licensed or approved drug or biologic: the package insert; for a licensed device, the device labeling.
- Investigational device: the proposed labeling and/or the material safety data sheet (MSDS).
- Marketed device: the final labeling.

So for his unapproved antibody he asks for the IB, and for the approved comparator tablet he pulls the package insert.